Tomás maintains an Agent Skill that helps a logistics firm draft shipping manifests. He had been rereading its `description` field and guessing whether it sounded persuasive enough for an agent to pick it up.

Guessing can be replaced by a direct test. He writes eval queries, which are realistic prompts labeled as should-trigger or should-not-trigger, runs each one through his agent with the skill installed, and observes whether the agent invokes the skill.

Before the first run he has to confirm that the skill is registered and discoverable by the agent. The way to do that differs from client to client: it may be a skills directory, a configuration file, or a CLI flag. If the agent cannot discover the skill, the test results say nothing about the wording of the description.